# Worked example: how much of a CI identity should you remove?

A build system reaches the Claude API through a service account and a federation rule, all managed with the Anthropic Terraform provider. The request says "remove CI from the staging workspace". Three readings lead to different destroys.

**Reading 1: only staging loses CI.** Destroying the `anthropic_federation_rule_workspace` for staging disables the rule there and nowhere else. First look at the rule's `applies_to_all_workspaces` value: if it is `true`, the rule remains enabled in staging after the destroy. Destroying the `anthropic_workspace_service_account` removes the account from staging, provided staging is not the organization's default workspace, where the account's role merely reverts to `workspace_user`.

**Reading 2: the CI identity is retired everywhere.** This touches `anthropic_federation_rule` and `anthropic_federation_issuer`, each archived permanently, and `anthropic_service_account`, which is archived permanently together with its service account keys.

**Reading 3: staging itself goes away.** Destroying `anthropic_workspace` permanently archives the workspace along with its Developer API keys, including keys unrelated to CI. If the cleanup also includes an `anthropic_telemetry_destination`, that OpenTelemetry destination is deleted.

Readings 2 and 3 cannot be undone, so ask the requester which one is meant. Some resource types also have deletion protection, enabled by default; while it is on, `terraform destroy` stops with an error and none of the effects above happen for that resource. The reference pages on the Terraform Registry (`registry.terraform.io/providers/anthropics/anthropic`) give each type's arguments and attributes, and include types that the Claude Platform docs leave out.